**Sprint retros and on-call handoffs in Claude Cowork**

When an engineering sprint ends, a team typically needs two documents. The sprint retro records what shipped, what slipped, and which themes deserve discussion. The on-call handoff tells the next rotation what it needs to know. Claude Cowork can draft both from a closed sprint cycle and the team's chat channels, and Claude Academy presents the workflow as a 10-minute engineering use case.

The two documents are requested as separate outputs because they serve different purposes. A retro is a conversation, while a handoff is operational. Mixing them in a single document buries both.

Cowork's Engineering plugin supplies skills for this kind of work. It covers postmortems, design docs, on-call handoffs and cost reviews. Two of its skills, invoked as slash commands, match the two documents:

| Skill | Produces | Reads from |
|---|---|---|
| `/tech-debt` | The sprint retro | The closed cycle and the team channel |
| `/standup` | The on-call handoff | The week's alerts and pages |

Both skills ship already structured to read a closed cycle and a channel window, meaning a stretch of messages such as the last two weeks. They split their output into discussion themes on one side and operational watch-fors on the other, which mirrors the division between the retro and the handoff.

The plugin is optional for this workflow. In an organization where an admin manages plugins, the Engineering plugin may not be available yet. In that case the user skips the plugin step and writes a plain prompt asking for the retro and the handoff, which works without it.